`GET /v1/sessions/{session_id}/threads/{thread_id}` is the GetThread request in Claude Managed Agents (beta). It retrieves one session thread, which is a per-subagent event stream in a multiagent session. The returned thread carries an `agent` snapshot along with `status`, `parent_thread_id`, `stats` and `usage`.

```
GET /v1/sessions/{session_id}/threads/{thread_id}
x-api-key: <key>
anthropic-version: 2026-10-21
anthropic-beta: managed-agents-2026-04-01
```